**Start with one repository**

One repository is the suggested scope for a first trial of Claude Code security controls. A pilot of that size lets an organization see how the controls perform in its environment before extending them more widely. The thing being tested is a set of layers, in which each control is meant to cover what the others miss. This recommendation is Anthropic's, and it appears in the "Getting started" chapter of "The enterprise guide to securing coding agents," dated November 23, 2026.